A test engineer named Tomasz built a strict checker for successful replies from Model Context Protocol (MCP) servers. It fails any reply that carries a field he did not list, and it also fails replies that have no metadata block. Valid servers keep getting flagged.

His checker should follow the `Result` interface of the MCP 2026-07-28 schema, which defines the common result fields:

```ts
interface Result {
  _meta?: ResultMetaObject;
  resultType: string;
  [key: string]: unknown;
}
```

Tomasz makes three corrections. The `_meta` field, of type `ResultMetaObject`, is optional, so its absence is acceptable. The `resultType` string is required from servers on this protocol version, although servers on earlier versions do not include it. The index signature `[key: string]: unknown` allows additional keys with any value, so an unlisted field does not violate `Result`.